A freelance data engineer named Tomás wants to stop Claude Code's sandboxed commands from opening his database password file. He is unsure which settings file accepts such a rule, and whether his other secrets are wide open while he has no rule at all.

The key he needs is `sandbox.filesystem.denyRead`, an array of path strings. It works in any Claude Code settings file: user (`~/.claude/settings.json`), project (`.claude/settings.json`), local (`.claude/settings.local.json`), or the managed settings that an organization deploys.

```json
{
  "sandbox": {
    "filesystem": {
      "denyRead": ["~/.pgpass"]
    }
  }
}
```

By default the key is unset. Sandboxed commands then have the default read access, and that default already leaves out common credential locations. Tomás adds entries only for the files, like `~/.pgpass`, that the default would otherwise expose.